**I've generated a skill skeleton and it's full of sample files. What do I build first, and do I have to keep all of that?**

Under Step 4 of the skill-creator guide in the plugin-dev plugin (anthropics/claude-plugins-official), implementation starts with the reusable resources identified during planning: the `scripts/`, `references/` and `assets/` files. This may require user input. For a `brand-guidelines` skill, for example, the user may need to provide brand assets or templates to store in `assets/`, or documentation to store in `references/`.

The samples don't all need to stay. The initialization script, `init_skill.py`, creates example files to demonstrate structure, and most skills won't need all of them. Delete any example files and directories the skill doesn't need.